At a logistics firm, Viktor's assistant mentions internal depot codes such as "DP7" that new dispatchers do not recognize. He wants the displayed text to show the depot's name.

A `MessageDisplay` hook in the TypeScript Claude Agent SDK is suited to this. Its input carries a `delta` string along with `turn_id`, `message_id`, `index` and `final`. Returning `displayContent` in `hookSpecificOutput` displays that text in place of the delta. Here `input` is the hook's `MessageDisplayHookInput`:

```typescript
return {
  hookSpecificOutput: {
    hookEventName: "MessageDisplay",
    displayContent: input.delta.replace("DP7", "North Depot"),
  },
};
```

Text without the code needs no special handling. Omitting `displayContent` displays the original, and so does returning the delta unchanged, which is what the replacement above produces when it finds no match.